An operations engineer is writing a command-line helper in Python that diagnoses failed scheduled jobs. She wants Claude to reason when a bug is subtle, and she wants only the final answer printed in the terminal.

Adaptive thinking fits: Claude determines per request whether to think and for how long, with no token budget to choose. With the Anthropic Python SDK and Claude Opus 5.6, the call looks like this:

```python
client = anthropic.Anthropic()

prompt = (
    "Our nightly job fails on the last day of some months, but "
    "not all. It adds one month to the current date. What is the "
    "likely bug?"
)

response = client.messages.create(
    model="claude-opus-5-6",
    max_tokens=16000,
    thinking={"type": "adaptive"},
    messages=[{"role": "user", "content": prompt}],
)

for block in response.content:
    if block.type == "text":
        print(block.text)
```

The loop prints only text blocks. That keeps the output to the answer, and it runs correctly whether or not Claude produced a thinking block for this request.